**I figured a Claude plugin is a plugin, so everything inside ours will load no matter how we distribute it. Is that right?**

Not quite, because it depends on the rollout route. For an organization on a Team or Enterprise plan, a plugin installed through Claude Code managed settings loads every component it contains. A plugin rolled out through organization settings on claude.ai goes to members' accounts, and the components that load depend on the surface where a member uses it, such as chat, Cowork or a Claude Code session synced from the account. Anthropic's "Plugin feature support across platforms" page shows what each surface supports. Check your components there before telling members what the plugin will do for them.